**Who Said What: Clay's Staff on Claude**

Clay is a sales outreach platform on which users choose the AI model they prefer. Demand from its user community led it to add Claude models. Three Clay employees quoted in Anthropic's case study each describe a different part of that change.

**Adam Eldefrawy, Software Engineer.** He recalled that users "were begging us to implement Claude" and that Clay's most advanced users "were really excited when we were able to ship Claude." He also addressed cost. Users took up the Claude family quickly, above all Claude 3 Haiku with its balance of cost-effectiveness and quality, and Eldefrawy said, "You can scale and do a lot more volume on Haiku a lot more cheaply than any other model."

**Maggie Williams, software engineer.** Her comments cover the implementation. She found that Claude was straightforward to integrate into Clay's product suite and that Anthropic's error messaging helped during debugging. Without naming a particular model, she said, "People love Anthropic. Claude's creative ability and speed outperform a lot of the other models we're looking at."

**Yash Tekriwal, Head of Education.** He put a scale on the demand, saying that hundreds of customers had asked when the models would be added. He also explained what Claygent, Clay's AI research agent, can do with Claude. It can scrape the public web for a prospect's podcast appearances, blog posts, media mentions and other thought leadership. A tailored prompt containing tone instructions and examples of good copy then yields a highly personalized email that refers to what was found.